The Investment Analyst Assistant, an upcoming tool that Bridgewater Associates was building with Claude on Amazon Bedrock in September 2023, handles uncertainty by asking questions. Aaron Linsky, CTO - AI/ML at the asset management firm, put it this way in Anthropic's announcement: "When the Investment Analyst Assistant isn't certain about the path to take, it will also ask clarifying questions before attempting to execute."